After comparing T cells with B cells in a trained scVI model, a research technician is left with a long results table and needs a short list of genes worth following up at the bench. scVI is the batch-correction model whose `differential_expression` method produced the table. In Anthropic's bio-research plugin, the scvi-tools skill's scRNA-seq integration reference keeps a row only when two conditions both hold: the column `is_de_fdr_0.05` is True, and the absolute value of `lfc_mean` is greater than 1.

```python
de_sig = de_results[
    (de_results["is_de_fdr_0.05"] == True) &
    (abs(de_results["lfc_mean"]) > 1)
]

print(de_sig.head(20))
```

Because the test uses `abs`, values above 1 and values below -1 both pass. The last line prints the first 20 rows of the filtered table.